**Q: I'm leaving academia to start a company. I believe the scientific-problem-selection skill from Anthropic's Bio-Research plugin covers founders too, not just academics. Does it?**

A: Yes, startup founders are one of its four listed audiences, alongside graduate students, postdocs and principal investigators. The skill suggests founders use it at company inception, for pivot decisions and for investor pitches. Their focus is Skills 1-4, which run from ideation through risk assessment and success metrics to parameter strategy (what to fix and what to keep flexible), plus Skill 8 for communication. The suggested timeline is 1-2 weeks for initial planning, with the plan revisited quarterly.